**Which label an MCP client shows to users**

A client displaying a Model Context Protocol (MCP) object, such as the prompt identified by a `PromptReference` in the 2026-07-28 schema, starts with the human-readable label meant for end users, which is the optional `title`. Without one, the client should fall back to the identifier meant for programs and logic, `name`. The fallback differs for a `Tool`: if `annotations.title` exists, it should be preferred to `name`.